The Python SDK's `messages.create` method needs only four arguments for a request that satisfies Claude Sonnet 5.6's rules and sets effort: `model`, `max_tokens`, `messages` and `output_config`. After the call, this example reports the stop reason and prints only blocks whose type is `"text"`.

```python
client = anthropic.Anthropic()

response = client.messages.create(
    model="claude-sonnet-5-6",
    max_tokens=4096,
    messages=[{"role": "user", "content": "Compare two ways to cache database queries"}],
    output_config={"effort": "medium"},
)

print(f"Stop reason: {response.stop_reason}")
for block in response.content:
    if block.type == "text":
        print(block.text)
```